Organizations that have enabled HIPAA are excluded from the changes to default blocks and limits on the write tools of Claude's Microsoft 365 connector, which other Team and Enterprise organizations will see on or after December 9, 2026. They don't get a notice about the tools. The limit that keeps users from choosing Always allow for 11 Outlook, Calendar, and Teams tools doesn't end when an admin sets Always allow, and it doesn't end when the connector is added for the first time.